Putting a single workspace on the workspace list of an organization's OpenTelemetry destination doesn't require replacing the whole list in the Claude API. A POST request names the telemetry destination first and the workspace last in its path, and it adds that one workspace:

```
POST /v1/organizations/telemetry_destinations/{destination_id}/workspaces/{workspace_id}
```

The operation behind this path and method is called Add a Telemetry Destination Workspace.